A developer building a workshop tool wants the facilitator to split off a small side group and send one participant into it. In the Zoom Windows Meeting SDK this is breakout room creation, a Level 3 operation: the code walks from the meeting service to the breakout controller and then to a creator helper. The Zoom plugin's singleton-hierarchy guide notes that only hosts get a valid `IBOCreator`, so the pointer needs a `nullptr` check before use.

```cpp
IMeetingBOController* boCtrl = meetingService->GetMeetingBOController();
IBOCreator* creator = boCtrl->GetBOCreatorHelper();
if (creator) {
    creator->CreateBreakoutRoom(L"Room 1");
    creator->AssignUserToBO(strUserID, strBOID);
}
```

`CreateBreakoutRoom` makes the room, and `AssignUserToBO` takes a user ID and a breakout room ID to place someone in it. The check guards the case where the app's user is not the host.